Students on a coding education site watch Claude Fable 5.2 debug their projects live. It often starts running tools with no word of its plan, and the students lose the thread.

With a human directly in the loop, this system prompt text fits:

```text
Before you start, say in a line what you're about to do; brief updates while you work help the user follow along. Close with a short recap that stands on its own (what you found, what you did, and what's next), so a reader who only sees the last message has the full picture.
```

On Anthropic's coding tasks, Claude Fable 5.2 then wrote a message before its first tool call in every run. Output tokens per task rose roughly 20 percent. For more interactive updates, pair the text with a reminder that the agent loop appends after several silent steps, where mid-conversation system messages are supported.